**Q: I came across something called "GitHub SEO Skill by Devkind" while browsing Claude plugins. Is that one of Anthropic's own plugins?**

No, Devkind made it. GitHub SEO Skill by Devkind is listed as a plugin in the Claude marketplace, where it carries the "Anthropic verified" label, and the listing credits it as "Made by Devkind". So the plugin is verified by Anthropic, while Devkind is its maker. As for what it is, the listing describes an Agent Skill for GitHub SEO, with SEO meaning search engine optimization, applied here to projects hosted on GitHub.